MCP tunnels remove the need to admit traffic from Anthropic's IP addresses. If your network can't allow that inbound traffic, a tunnel still lets Claude use a Model Context Protocol (MCP) server inside it, because the tunnel's connections start from within the network and call for no inbound firewall rules. The feature is in research preview on Claude Platform and is available in Claude Enterprise.